**We keep a local copy of each Managed Agents session. Is it safe to overwrite it with the `session.updated` payload, and what should we do when a session is deleted?**

Merge the payload instead of overwriting. In Claude Managed Agents (beta), `session.updated` includes only the fields that changed, so replacing your copy would drop everything else. The event fires when a session update request changed at least one field. The updates apply on the next turn, which means your copy can show a new value before it takes effect.

Deletion is reported by `session.deleted`. That event ends any active event stream, and the session emits no further events after it, so your listener has nothing more to wait for.